**The same failure message returns right after cleanup**

You fixed the setup error for an MCP tunnel in Claude Enterprise, deleted the `mcp-tunnel-setup` Job and the other objects left by the failed attempt, and synced in Argo CD. The attempt stopped at once, repeating the original message. That combination, an immediate failure with the first sync's wording, calls for one simple action: trigger another Argo CD sync.